Suppose a PagerDuty incident event from one MCP (Model Context Protocol) server should lead to a tool call on a different server. The application or orchestration layer has to connect the two, because SEP-3415, the Events extension created 2026-10-05, provides no cross-server event routing. A developer hoping to have a prompt template filled in automatically whenever a given event fires will also find nothing for it yet: that idea, called event-bound prompts, was left for future work.